The developer of an airport-parking support bot assumed that lot operators would see a success message somewhere after agreeing to cover their own Claude costs. Her return page is a bare dashboard, and she is deciding whether it needs anything more.

She is using Linked billing, in beta on the Claude API, where a customer links its Claude organization on `auth.claude.com` and pays for the app's usage. The last screen of that approval shows what the app can do, including the spend cap, and has the **Link and authorize** button. After the click, Anthropic's approval page displays no confirmation screen. The browser goes straight back to the app.

Her page is the next thing the operator sees, so an on-screen message that the link succeeded has to come from her app.